Halfway through cutting a match's highlight reel, a sports app's clipping job reports progress while Claude is paused. The developer wonders whether the pause itself should be marked unfinished, since the reel isn't done.

It can't be. With async tools on the Claude API, on a supporting model, a `wait` call gets an ordinary `tool_result`, never a running result (one with `"status": "running"`). Late results, meaning later results for an earlier slow call, go in the same `user` message. When the message has one, running or final, Anthropic recommends `A result arrived.` The API doesn't check this wording.

```json
{
  "role": "user",
  "content": [
    { "type": "tool_result", "tool_use_id": "toolu_02", "content": "A result arrived." },
    {
      "type": "tool_result",
      "tool_use_id": "toolu_01",
      "content": "First half clipped. Still running.",
      "status": "running"
    }
  ]
}
```